# Briefing: where totalVI data sits in AnnData, and which plots read it

The CITE-seq reference in the scvi-tools skill of Anthropic's Bio-Research plugin keeps RNA and surface protein data in a single AnnData object. Its plots depend on finding each piece in a particular slot.

**Protein inputs.** The reference's `analyze_citeseq` function matches cells across the RNA and protein objects with `adata_rna.obs_names.intersection(adata_protein.obs_names)`, so a cell missing from either modality is excluded. Protein counts go to `obsm["protein_expression"]` and their labels to `uns["protein_names"]`. The object is then filtered: genes beginning with MT-, mt- or Mt- are marked as mitochondrial for human and mouse data, cells need `pct_counts_mt` under 20, and genes need to appear in 3 or more cells.

**Normalized RNA.** This lives in a layer. When only RNA is wanted from the trained totalVI model, the protein half of the result is discarded:

```python
rna_normalized, _ = model.get_normalized_expression(return_mean=True)
adata.layers["totalVI_normalized"] = rna_normalized
```

**The gene plot.** A dot plot reads that layer to show, per Leiden cluster, the first 20 genes of `de_sig`, the table of significant differentially expressed genes:

```python
sc.pl.dotplot(adata, var_names=de_sig.index[:20].tolist(), groupby="leiden", layer="totalVI_normalized")
```

**The protein plot.** Denoised protein values are held in `adata.obsm["protein_denoised"]` and addressed by column number. The name list provides the lookup: `adata.uns["protein_names"].index(protein)` returns the column, and `sc.pl.umap` is colored by it. The reference's example draws a separate subplot for each of CD3, CD4, CD8, CD19 and CD14.